# Design note: Claude Code hook events with their own exit code rules

The general contract for a Claude Code hook has three outcomes. Exit 0 is a success, exit 2 is a blocking error, and any other code or kind of failure is a non-blocking error. Claude Code uses the outcome to decide whether the triggering action, such as a tool call or a prompt, continues. A script that serves several events must allow for the departures below.

| Event | Rule |
| :- | :- |
| `WorktreeCreate` | Every non-zero code fails the creation of the worktree, regardless of the JSON printed. |
| `WorktreeRemove` | Every non-zero code fails the removal if the directory still exists afterward. |
| `Stop`, `SubagentStop`, `TaskCompleted`, `TeammateIdle`, and a plugin's `UserPromptSubmit` hook | Exit 2 drops to a non-blocking error when stdout is blank and stderr contains `No such file` or `can't open` in any letter case. |
| `Elicitation`, `ElicitationResult` | `hookSpecificOutput` is applied on exit 0 and ignored on every other code. |
| Events that discard hook output, such as `StopFailure` | JSON is ignored on any code, but side-effect fields like `terminalSequence` still fire. |

The third row exists because Claude Code takes that combination to mean the script is missing. Where the path really is wrong, correct it. Where the path is fine and the hook means to block, print `decision: "block"` JSON with a `reason` on stdout and exit 0.

For shared scripts, `exit 1` is not harmless on the worktree events, and an elicitation answer survives only on a path that ends in `exit 0`. The `hook_event_name` input field tells the script which event fired.